Chiara's agent runs test suites for a mobile team. Now and then a long run exceeds its time limit and gets moved to the background automatically, and her status page wrongly treats the step as finished. She has been guessing at these cases from elapsed time.

The Claude Agent SDK for TypeScript marks them explicitly. The result of a Bash tool call is described by `BashToolOutput`, and version 0.3.210 added `timedOutAfterMs` to it. The field is set when a command is auto-backgrounded on timeout. Chiara can test for it:

```ts
if (output.timedOutAfterMs !== undefined) {
  // show "moved to background after timeout"
}
```

On 0.3.210 or later, this check replaces her elapsed-time guess.